**Five Claude Managed Agents errors compared**

The troubleshooting list in `cma-api.md`, the API reference of Anthropic's launch-your-agent skill for Claude Code, pairs common errors from the Claude Managed Agents API with a cause and a fix. Five of them are compared below.

| What comes back | When | Cause given by the skill | Fix given by the skill |
|---|---|---|---|
| 401 or 403 | An API call | The key is not in `.env`, the key has a typo, or there is a billing issue. | Correct `.env`, `source` it again and retry once. |
| 400 mentioning "tools" | Creating an agent | Built-in tools were listed individually. | Use the toolset wrapper shown below. |
| 405 | Manually running a deployment | curl defaulted to GET. | Send an explicit `-X POST` with a `{}` body. |
| Version conflict | Updating an agent | The list names no separate cause. | Re-fetch the agent and retry with its current `version`. |
| "control characters … not allowed" | Parsing a response with jq | The response embeds the agent's `system` prompt with literal newlines. | Parse with `python3` instead. |

The toolset wrapper takes `configs` overrides where they are needed, and it replaces entries such as `{"type":"bash"}`, which the skill says never to use:

```json
"tools": [{"type": "agent_toolset_20260401"}]
```

The last row differs from the other four because the complaint comes from jq, the command-line JSON parser, and not from the API. Python's `json.JSONDecoder(strict=False)` is the skill's replacement, shown here reading a response saved to `/tmp/resp.json`:

```bash
python3 -c "import json,sys; d=json.JSONDecoder(strict=False).decode(open('/tmp/resp.json').read()); print(d['id'])"
```